**Why is captured tool output cut short in Claude Desktop telemetry?**

*Long tool outputs and model responses arrive truncated in our collector. Is there a length cap in Claude Desktop on 3P?*

Yes. The managed-configuration key `otlpAttrMaxChars` ("Telemetry attribute length limit") sets the maximum length, counted in characters, of captured content such as a raw API body. Claude Desktop on 3P (third-party deployments) supports it since version 2.31226.0, and it takes an integer from 256 to 15,000,000. When the key is unset, tasks and Code sessions use 61,440 characters.

In tasks and Code sessions the limit covers three kinds of content: model responses, tool content and raw API bodies. User prompts are not subject to it.